A second-year law student at a housing clinic has just filed a tenant's answer with the court. Nothing else has changed, but she wants the client to know the paperwork went in. She wonders whether the clinic has a short form for this kind of note.

The client-letter skill in the legal-clinic plugin of Anthropic's claude-for-legal repository covers it. Among its templates is one called "Brief status update," meant for routine "we filed it" or "we're waiting" notes to clients. The skill's argument hint lists `update` alongside `appointment` and `doc-request`.

The template exists so students aren't typing the same letter every week, and its scope is narrow. If she needs to give the client a fuller account of where the case stands, the skill directs her to `/status client` instead.